# Swapping the old Compose stack for the new one

A property-management firm runs maintenance-scheduling agents on one Docker host with self-hosted Claude Managed Agents. The backup is done and the new archive is extracted. The developer wants to avoid shutting the old version down only to find that the new one has no settings file.

The Docker Compose switch guards against that. From the old Compose directory, the first command stops the old stack only if the new `.env` exists:

```bash
ls "<new-directory>/.env" && docker compose down
```

The second command builds and starts the new stack, and it waits until the server is healthy:

```bash
cd "<new-directory>" && docker compose up --build -d
```

In both, `<new-directory>` is the full path of the `compose` directory in the new archive. The new release migrates the database before starting the server. The `down` command must not include `-v`, because that option deletes the database.